**Worked Example: An Instructor Weighs the Focused Approach**

An instructor has limited class time for the AI Fluency Framework, which consists of four competencies: Delegation, Description, Discernment and Diligence. She works through "Mapping Your Teaching Context," the 10-minute exercise in Lesson 1 of Claude Academy's course on teaching AI Fluency. The exercise uses a conversation with an AI assistant to establish a teaching context and explore how each teaching approach might work for the students.

After sharing the lesson's fluency summary and video transcripts with Claude, she writes:

> I'm an educator preparing to teach the AI Fluency Framework in an upper-level writing course. I have two class sessions for it. Most of my students already use AI regularly, and they want to get better at working with it on their writing. Everyone has a laptop in class.

The message covers what the exercise asks for: her teaching situation and course details, the students' background, AI experience and motivation, and possible constraints such as class time and technology access. Institutional policies would belong here too if any applied. She describes the students as a group, because the exercise calls for protecting their personal data.

She then tests the approaches against the three things a choice should match. On readiness, her students are experienced with AI. On time, she has two sessions. On learning goals, she wants depth in Discernment.

The focused approach fits these answers. It is a deep dive into a single competency, and it benefits more experienced students by providing greater depth. Had her class been made up of beginners needing structure, the linear approach would have been the better match.